`claude-mythos-preview`, the model ID of Claude Mythos Preview, works with the web search tool on three platforms. They are the Claude API, Claude Models on Google Cloud (Google managed) and Microsoft Foundry. The web search tool gives the model real-time web content and returns citations for its sources. On the Google managed offering, only the basic version, `web_search_20250305`, is provided.